**Practicing coding while Claude Code finishes the task**

A developer who wants hands-on practice while the work still gets done can have Claude Code split the job. Routine implementation stays with Claude, and a few lines go to the developer wherever a real design choice comes up: how to handle errors, which data structure to use, or how to write business logic that has several valid approaches. Claude explains its own choices along the way in blocks labeled `Insight`, the same ones that the Explanatory style produces. The built-in output style that behaves this way is called Learning.